Before a client runs its own tool for a Claude Managed Agents session, it needs three pieces of information: which tool was called, with what arguments, and whether the call is permitted. They arrive as `name`, `input` and `evaluated_permission`. The last one takes the value `allow`, `ask` or `deny`, and the event loop branches on it for every call.

```typescript
console.log(event.name, JSON.stringify(event.input), event.evaluated_permission);
```

All three fields, read above in TypeScript from a beta `client.beta.sessions.events.stream` event, come on the event of type `agent.custom_tool_use`.